**Decision guide: matching a task to a skill in the ClickHouse Best Practices plugin**

Each skill in the ClickHouse Best Practices plugin, available in Claude's marketplace, comes with a description of the situations it is meant for. The questions below sort four of those skills by task.

**Is the task a system design?** If you are designing a ClickHouse architecture, choosing between ingestion patterns or modeling patterns, or turning general best practices into a design for one specific workload, the skill is clickhouse-architecture-advisor. Its description says it must be used in those cases and that it complements the plugin's clickhouse-best-practices skill.

**Do you have tabular data and slow pandas code?** For a pandas DataFrame, or for parquet, csv, Arrow or json data that needs filtering, grouping, aggregating or joining, the skill is chdb-datastore. It provides chDB DataStore, which offers the same API as pandas, and it also covers requests to speed up slow pandas.

**Would you rather write SQL?** Then chdb-sql applies, particularly for analytical SQL. Its targets include local parquet, csv and json files, URLs, S3 paths and remote databases, among them Postgres, MySQL, MongoDB, ClickHouse Cloud, Iceberg and Delta Lake.

**Are you parsing or producing RowBinary?** The clickhouse-js-node-rowbinary skill generates TypeScript/JavaScript code for ClickHouse RowBinary streams used with the ClickHouse HTTP server. It works in both directions, reading and decoding as well as writing and encoding.